**Q: We run Claude through Amazon Bedrock and Microsoft Foundry. Can we use one-turn system messages there, and do we need to opt in?**

Turn-scoped system messages (`role: "system"` with `clear_at: "next_user_message"`) are in beta and require the `mid-conversation-system-clear-at-2026-08-21` beta header. They are available wherever other mid-conversation system messages are.

The platforms are the Claude API, Amazon Bedrock, Claude Platform on AWS, Claude Models on Google Cloud (Anthropic managed and Google managed), and Microsoft Foundry. On Bedrock's `bedrock-runtime`, access is through InvokeModel only, not Converse.

The models are `claude-fable-5-2`, `claude-mythos-5-2`, `claude-fable-5-1`, `claude-mythos-5-1`, `claude-fable-5`, `claude-mythos-5`, `claude-opus-5-6`, `claude-opus-5-5`, `claude-opus-5`, `claude-sonnet-5-6`, `claude-sonnet-5-5`, `claude-haiku-5-5`, and `claude-opus-4-8`.